A sales trainer built a small quiz in a Claude chat and wants to send the link to new hires, as he did last spring. This time the option to share it is missing, yet a colleague can still open the link he sent months ago.

Both observations match a change in Claude Desktop v1.37937.0, released on 2026-08-25. That version removed sharing of chat artifacts for members of organizations whose admin has turned Artifacts off. Links that had already been shared were left alone and keep working, which explains why the spring link still opens. The removal depends on the organization's setting, so the thing to check is whether his admin has Artifacts turned off. If so, he can't share the new quiz from the app, and the admin is the person to talk to.